Before handing Claude a job that involves several supplier websites, Amara, a restaurant owner, wants to decide how often it will pause for her approval. She uses a laptop in the back office and an Android phone on the floor, so she needs to find the control on both.

That control is **Permission mode** in unified Claude, where chat and Claude Cowork share a conversation. It determines when Claude asks before it acts.

On web or desktop, she clicks **Manual** or **Auto** at the bottom of the message box. On iOS and Android, she taps **+** and then **Permission**, which may sit under **More**. The mobile apps call the modes **Manually approve** and **Automatically approve**.

Manual has Claude ask before using new tools or opening new sites. Auto lets it continue without asking about each step, with automated safety checks before most actions.